**"Hosting your agent"**

This Claude Agent SDK recipe in the Claude Cookbook, by Kevin Tang and Anav Sharma (May 2026), covers deployment. It takes a research agent through three tiers of operational maturity: Docker, Modal and Kubernetes. The container image is identical at every tier, and so is the HTTP interface, which means the deployment target changes while the packaged agent does not.